**Has anyone actually tested replaying Sonnet or Haiku thinking to Opus? I'd like results, not theory.**

Yes. On 2026-10-14, `thinking` blocks produced by Claude Sonnet 5.5 or Claude Haiku 5.5 were replayed to Claude Opus 5.5 under two conditions. With the history left as it was, the result was `[]`, meaning no findings were reported. After the first user message was edited, the block was dropped with `prefix_binding_mismatch`, the reason given when the conversation ahead of a block differs from what its signature recorded. That comparison is the preserved-thinking prefix check, and the test showed Claude Opus 5.5 applying it to blocks that another model had written. The edit caused the drop, and the move to Opus 5.5 alone caused none.